# Decision guide: which credential will my Claude API client pick?

Use this guide with the Anthropic Python SDK v2 or TypeScript SDK v1, both on Claude API version `2026-10-21`. A client holds one credential, so walk down the questions and stop at the first yes.

1. **Does your code pass a credential?** That one is used alone. The client searches neither the environment nor the disk for another.
2. **Is `ANTHROPIC_API_KEY` set?** The key is used. If `ANTHROPIC_AUTH_TOKEN` is set as well, you get a single logged warning.
3. **Is `ANTHROPIC_AUTH_TOKEN` set?** The token is used.
4. **Is `ANTHROPIC_PROFILE` set?** The profile it names is used.
5. **Are the workload identity federation variables set?** They supply the credential.
6. **Otherwise,** the active profile on disk applies: the one named in the `active_config` file, or `default`.

## Choosing a setup

**You want a token and the environment also has a key.** Pass the token in code, or leave `ANTHROPIC_API_KEY` unset. If older code stripped `X-Api-Key` from requests to get token-only behavior, delete it. Stripping `Authorization` in its place would take the token away.

**You want a profile and federation variables are present.** Set `ANTHROPIC_PROFILE`. The order of steps 5 and 6 is new. TypeScript v0 put the active profile first, and Python v1 did so when `ANTHROPIC_CONFIG_DIR` was set or an `active_config` file existed.

**You set `ANTHROPIC_PROFILE` in a TypeScript program.** Make sure the profile exists. Version 0 passed over a missing one, but in v1 the first request throws an `AnthropicError`. A no-argument `loadConfig()` resolves in the order above and fails with the same error.